The command succeeded and printed no warning, but the credential for a fitness studio's membership-support agent came back without the permissions that the developer had asked for. He had fed the settings to the `ant` CLI through standard input.

Some `ant` releases silently drop `scope` when it arrives that way. When creating a `wag` credential for workload authorization grants, the beta, by-request Claude Managed Agents feature that lets an agent call an MCP server as itself, pass the `auth` object with the `--auth` flag:

```bash
ant beta:vaults:credentials create \
  --vault-id vlt_011CZkZDLs7fYzm1hXNPeRjv \
  --display-name Tickets \
  --auth '{type: wag, mcp_server_url: "https://mcp.example.com/mcp", scope: "tickets:read"}'
```

Swap in your own vault ID, server URL, and scopes. Because `scope` is immutable, the studio's first credential can't be patched and has to be replaced.